**Q: What happens if I ask Claude to close the month with Anthropic's small-business plugin and my accounting software isn't reachable? And what if I have two systems hooked up?**

With no ledger reachable, the plugin's close-month skill tells Claude to stop, say what is missing by category, and offer the CSV path from `month-end-prep`, the skill that handles reconciliation. Claude is told not to produce a partial close packet. The skill's reasoning is that "Reconciliation without a ledger is not a close."

Two connected ledgers are handled with a question. If, say, both QuickBooks and Xero are connected, the skill has Claude ask which one holds the books being closed and then name that ledger in the packet.